**Q: When did the 2024 change to Anthropic's consumer terms kick in? I need the exact date.**

May 1, 2024. Anthropic updated its Consumer Terms of Service, which relate to its consumer services such as Claude Pro, and that round of changes took effect on the first of May 2024. Anthropic explained that it reviews its policies and terms in order to give users the highest level of protection and clarity. The main subject of the May 1, 2024 revision was how people pay for and manage a subscription to a consumer service when they bought that subscription through an app.